Anthropic's deployment guide for the legal industry, introduced on May 15, 2026, includes material on customizing Claude for a specific legal organization. It describes four means of customization: connectors, skills, subagents, and plugins. According to Anthropic, these adapt Claude to the playbooks, precedent, and house style of a law firm or an in-house legal team.